**If a victim completes someone else's MCP elicitation link, isn't the worst case just a failed login?**

*I figured the tokens would go to whoever finished the OAuth screen, so forwarding the link gains an attacker nothing.*

Without mitigation, the tokens go to the attacker. Consider URL mode elicitation in the Model Context Protocol (MCP), where a server sends the user to an external URL, used here for OAuth with the server acting as a client of a third-party service. Alice, the attacker, triggers the request and tricks Bob into authorizing. The benign server receives the callback or redirect from the third-party authorization server and assumes it belongs to Alice's request. It binds the third-party tokens to Alice's session and identity instead of Bob's, which is an account takeover.

The 2026-07-28 specification therefore says servers **MUST** ensure the same user starts and completes the flow.